The setup file for Enterprise Frontier Safeguards (EFS) customer-owned storage, which you get from the Claude Console, doesn't give your own team access to review or respond to Safety Cases in a Cloud Storage bucket. EFS is in beta. You grant that access yourself in Google Cloud IAM. Limit read access to `transcripts/`, `review-cases/`, `review-summaries/`, `review-notices/`, and `review-responses/` in your organization's folder, and limit create access to `review-responses/`.